**Q: I assumed Claude's Databricks integration just runs one SQL query. Can it really handle something like valuing a new deal?**

It can do more than one query, because Claude can combine three Databricks resources. For a new deal valuation, Claude might first use Genie, which turns plain English into SQL, to query market comparables for similar-sized companies in the target's sector. Next it might call a Unity Catalog function that your organization defined. In Claude Academy's example private equity firm, that is `estimate_debt_capacity()`, which models leverage scenarios and stress-tests covenant compliance. Claude might then use AI Search (formerly Vector Search) on the firm's due diligence index to find value creation playbooks and precedent transactions. The function and index are that firm's own resources.